On his first week at a bond desk, a junior trader wants to run a relative value check but is unsure what information to have ready. He has a RIC for the bond and a rough idea of a comparable issue.

The LSEG Financial Analytics Plugin's `/analyze-bond-rv` command states its inputs in an argument hint:

```
/analyze-bond-rv <ISIN, RIC, or CUSIP> [vs benchmark]
```

The command tells Claude to ask the user for three things. The bond identifier or identifiers are required and may be given as an ISIN, RIC or CUSIP, so his RIC is enough. A benchmark bond for comparison is optional, which the square brackets in the hint also show, and his comparable issue can fill that role. A valuation date is optional too; if he leaves it out, it defaults to today.